**Q: Our Claude apps gateway shows a startup warning about a `${...}` placeholder in one of our managed MCP servers. Is this new, and what is it telling me?**

The warning was added in Claude Code 2.1.334 on December 1, 2026. In that release, the Claude apps gateway began warning at startup when a managed MCP server held a `${...}` placeholder that Claude Code would send as written. "As written" means the literal placeholder text goes out, with its dollar sign and braces, rather than a value in its place. Look at the managed MCP server that holds the placeholder and check whether you expected that text to be replaced. If you did, the warning is telling you that Claude Code would not replace it there.